Kenji, a technical writer, found out from a customer that the published API reference still describes an endpoint the developers changed two releases ago. He cannot read every commit, and the architecture diagrams are drifting too.

Anthropic's guide "Scaling agentic coding across your organization," reflecting insights as of August 2025, suggests a type of agent it calls a continuous documentation engine. These agents monitor code changes, understand architectural decisions, and automatically update technical documentation. According to the guide, they can keep API documentation, system diagrams, and runbooks (written operating procedures) in sync with the actual implementation.

The approach addresses Kenji's problem because the agent watches the code itself, so updates follow from what was really built. The guide lists it as one example of the specialized agents teams build on agentic coding platforms like the Claude Code SDK, and Kenji could propose it to his engineering group in those terms.